**Q: A tutorial I'm following treats Claude's Files API as a beta feature and sets a special header for it. I'm starting a fresh .NET service. Is that still how it works?**

No, that tutorial is out of date. The Claude Files API is out of beta. With Anthropic's C# SDK you call it through `client.Files` and send no beta header at all. The one condition is the SDK version: this needs 12.41.0 or later, so check which version your project references before you write any upload code.

The header in your tutorial is probably `files-api-2025-04-14`. Leave it out of new code. If you inherit older services that still send it, migrate them off that header and onto plain `client.Files` calls such as `client.Files.Upload` and `client.Files.Download`.